**Q: When is it legitimate to bypass the Jackson compatibility exception in the Anthropic Java SDK? I run both sync and async clients.**

The bypass is intended for one situation: the SDK threw its version exception, and you are certain that your Jackson version is in fact compatible. Jackson is the JSON library that the SDK depends on, and versions 2.13.4 and higher are compatible.

In that situation, disable the check using `checkJacksonVersionCompatibility`. It is available on `AnthropicOkHttpClient` and on `AnthropicOkHttpClientAsync`, so both of your clients are covered.

Understand what you give up: once the version check is disabled, there is no guarantee that the SDK works correctly. If you are unsure about the version, leave the check on and move to a compatible Jackson release, such as the default 2.19.4.